A community theater's box-office agent uses tools behind an AgentCore Gateway. A volunteer renamed the gateway target, the server that supplies those tools, from `seats` to `seating`. No request failed, so the developer assumed nothing needed attention.

A lack of errors proves nothing here. In Claude Managed Agents on Amazon Bedrock (beta), a name in an MCP toolset's `configs` that matches no tool raises no error. The entry for `seats___cancel_show` now matches nothing, because the gateway calls that tool `seating___cancel_show`. A tool meant to be disabled can stay enabled. Under `auto`, where a call can run, wait or be denied, or under `always_allow`, a call meant to be held for approval can run without it.

The developer compares each entry with the gateway's tool list, corrects the names, and repeats that check whenever the gateway's targets or tools change.